# Handoff Note: Watching a Running Hillclimb

You are taking over a `/claude-api hillclimb` session on our Claude-powered research agent. The loop changes the app, reruns a fixed eval and compares scores.

**Silence is normal.** We answered one question about rounds, and that answer sets both when the loop stops and when it checks in. The options were until plateau, one round at a time, or N rounds, and we chose with the size of a full pass in view (cases × reps on our model, plus rough minutes). We picked until plateau, so the loop proceeds autonomously until it has something to report.

**If it reports before the target flattens,** look at the guardrails. These are the recorded metrics other than the target, and they must not regress outside noise. Under until plateau, a guardrail regression beyond noise halts the loop on its own.

**If the runner will not launch,** check the harness. `harness_paths` in `_state.json` holds repo-relative paths to the runner script, the grader and every file that the eval command executes. The runner declines to start when any of them differs from what it was at the last run with `--approve-harness`.

1. Find which listed file changed and read the edit.
2. If the edit is unwanted, undo it.
3. If it is wanted, run the runner with `--approve-harness` to accept the current state.

Please review before approving. The stop exists so that an unreviewed edit becomes visible and does not quietly turn this into a different eval.

**A limit to remember.** The check covers only the files it digests. The session allowlist for the runner command is the boundary itself.